**Office hours: a conversation about running agents and managing deployments**

Wen had just merged her first agent file and brought her questions about Claude Managed Agents to Idris.

**Wen:** I ran `ant apply` and approved the plan. How do I try the agent out?

**Idris:** Start a session for it. `ant apply` created the agent from your file, and a Managed Agents session is how you run it.

**Wen:** Our service talks to Claude through an SDK. Do I have to shell out to `ant` because that's what made the agent?

**Idris:** No. Sessions can be started from a Claude SDK just as they can from the `ant` CLI, so use whichever fits the moment.

**Wen:** We also want a scheduled deployment. What should I know about those?

**Idris:** Three things to begin with. Its deployment fields define it, it keeps a run history that you can look back at, and you can pause it.

**Wen:** Can it sit in the repository next to the agent?

**Idris:** Yes. Deployments are on the list of resources that `ant apply` declares as files and keeps in sync, together with agents, environments, skills, memory stores, and vaults. You need CLI version 1.30.0 or later. Once the file is written, preview the project from the repository root and then apply it:

```bash
ant apply --dry-run .
ant apply .
```

**Wen:** Is there anything that tends to go wrong?

**Idris:** Forgetting `claude-lock.json`. That lockfile maps each file to the ID of the resource it created, so commit it, and the next run will update the same deployment instead of creating a new one. In CI, name the project directory, as in `ant apply --yes .`, because a bare `ant apply --yes` reconciles only the files that the lockfile already tracks and would skip your newly added deployment file.